A chief revenue officer weighing Salesforce in Claude, a beta product, wants to hear what executives elsewhere say about it. Anthropic's Claude for sales page carries two testimonials.

David Eckstein, a Chief Financial Officer, said: "With Salesforce in Claude, our sellers turn live data into meeting briefings in seconds instead of hours. As our sales team grows, every new rep starts with a full picture of the law firms we serve."

Alexa Vignone, a President and Chief Revenue Officer, said: "With Salesforce in Claude, sellers can start the day with the pipeline review already done and the account history already there. That time goes straight back into customer conversations."

These are the executives' own claims. Eckstein speaks to briefing speed and new reps, and Vignone to time returned for customers.